**I cover a dozen names and I'm looking at the `earnings-preview` command in the equity-research plugin of `anthropics/financial-services`. My understanding is that it has Claude pull in a skill and lay out consensus numbers plus upside and downside cases before a company reports. Have I got that right?**

That is correct, with two additions: there is a base case alongside the upside and downside cases, and there is a list of metrics to watch. The command tells Claude to load the `earnings-preview` skill, which shares the command's name, and then to build a pre-earnings analysis with three components: consensus estimates, key metrics to watch, and bull/base/bear scenarios. Anthropic's repository, Claude for Financial Services, states that its outputs are drafts staged for human sign-off and that you are responsible for verifying them.